Near the end of a busy sprint, a mobile developer named Hana notices that Claude hasn't taken up her new GitHub pull request. It left a note about usage instead.

That note is from PR Steward, Claude Code's pull request watcher: `PR Steward hasn't started: your organization has no extra usage available`. An Owner of her Claude organization has to add usage credits or raise the spend limit in **Organization settings > Usage**, at https://claude.ai/admin-settings/usage.

What happens afterward depends on how the start was triggered. If Hana asked PR Steward to start, it starts when she asks again. If she didn't ask, it starts at the next push. A pull request opened by a bot is the exception, and there she should comment `@claude steward` instead.